**Q: In the TypeScript Claude Agent SDK, how do I make sure my model switch lands before the second message goes out?**

Pass `query()` an async generator of `SDKUserMessage` objects as `prompt`, and hold the second message behind a promise. After the first `result` message, run the setters, then release it.

```typescript
import { query, type SDKUserMessage } from "@anthropic-ai/claude-agent-sdk";

function userMessage(text: string): SDKUserMessage {
  return { type: "user", message: { role: "user", content: text }, parent_tool_use_id: null };
}

let startSecondTurn!: () => void;
const secondTurnReady = new Promise<void>((resolve) => {
  startSecondTurn = resolve;
});

async function* turnPrompts(): AsyncGenerator<SDKUserMessage, void> {
  yield userMessage("Reply with exactly: ready");
  await secondTurnReady;
  yield userMessage("Reply with exactly: done");
}

const session = query({ prompt: turnPrompts(), options: { model: "claude-sonnet-5" } });
let completedTurns = 0;

for await (const message of session) {
  if (message.type === "assistant") {
    console.log(message.message.model);
  } else if (message.type === "result") {
    completedTurns += 1;
    if (completedTurns > 1) break;
    await session.setModel("claude-opus-5");
    await session.setPermissionMode("acceptEdits");
    startSecondTurn();
  }
}
```

`message.message.model` on assistant messages shows which model answered. On the Claude API, that is `claude-sonnet-5` first, then `claude-opus-5`.